**Every time someone launches Claude Code I get a tiny ungrouped spend event with one output token or none. Misconfiguration?**

No. That `spend.metered` event comes from Claude Code's usage-limits check, which runs at moments such as startup. In the Claude apps gateway's audit log you can recognize it by two traits: it has no group, and it shows one output token at most. Skip it when you're working out why a developer's spend is missing from their group's total. The events worth investigating are the developer's other requests that lack a `billing_group` field, and for those the next step is to see whether a `billing_group_ignored` field is present.